Influencer disclosure, fake reviews and testimonials fall under endorsement guides that were updated in 2023, according to Anthropic's claude-for-legal product-legal plugin. On dark patterns and negative options, the plugin points to the FTC "click to cancel" rule and flags that its current status needs verifying. Both items are entries in the Product Legal Currency Watch (`references/currency-watch.md`), which is current as of May 2026.